**Q: I'm new to the comps-analysis skill in Anthropic's market-researcher plugin. Does Claude write the formulas as it goes, or enter the numbers first?**

Numbers come first. The comps-analysis skill, part of the market-researcher plugin in the anthropics/financial-services repository, teaches Claude to build comparable company analyses ("comps", spreadsheets that benchmark a company against its peers). It tells Claude to input all raw data before writing any formula, in the skill's words: "Complete the blue text before writing formulas." Blue is the color for inputs, and black is the color for formulas. Once the inputs are in place, Claude is to build formulas row by row and test each calculation before moving on to the next.